**Q: I'm designing a new transport for MCP. I figured I need a permanent server-to-client channel so the server can ask for sampling whenever it likes. Right?**

Not for that purpose. SEP-2260, the Model Context Protocol proposal created 2026-02-16, gives future transport implementations a guarantee: sampling requests (LLM assistance) and elicitation requests (user input) occur only within the scope of a client-initiated request. Your transport therefore doesn't have to support arbitrary server-initiated request/response flows on standalone channels, and request-scoped bidirectional communication is enough for them. Request correlation and lifecycle management get simpler as a result. The SEP has Final status and doesn't reflect later protocol changes, so read the current specification before settling the design.